A catering company keeps a long menu style guide that has already been uploaded and has a file ID. Its developer is about to paste the whole guide into every request that asks an agent for a banquet menu.

Pasting is unnecessary. In Claude Managed Agents, a beta API, the `user.define_outcome` event describes a task and carries a required `rubric` for grading the result. The rubric comes in two forms, chosen by its own `type`. The file form refers to the guide by ID:

```json
"rubric": { "type": "file", "file_id": "file_01..." }
```

The text form puts the criteria inside the event, in a `content` field. It suits a one-off job such as a picnic menu:

```json
"rubric": { "type": "text", "content": "Five dishes, all served cold." }
```

Either form satisfies the requirement. Requests to these endpoints need the `anthropic-beta: managed-agents-2026-04-01` header.